A visitor who wants to know why a cookie appeared after using an Anthropic website can start by asking what job it does. Cookies that supply basic functionality are called necessary cookies, those that enhance performance are analytics cookies, and those that help promote Anthropic's Services are marketing cookies. Because Anthropic may revise its cookie listings occasionally, the entries can change. For the reasoning behind cookie use, the place to look is the Anthropic Cookie Policy.